# Spot the errors: a draft browser use integration

A developer is adding Claude's browser use tool to a Messages API request and handling the tool calls in their own executor. Find four mistakes in the draft.

The `tools` array contains these two entries, plus a custom helper tool named `browser`:

```json
[
  {
    "type": "browser_toolset_20260801",
    "configs": { "navigate": { "defer_loading": true } }
  },
  {
    "type": "browser_toolset_20260801",
    "configs": { "read_console": { "enabled": true } }
  }
]
```

After a successful `close_tab` call, the executor returns the text "Tab closed" followed by a `browser_state` block, the content block that reports the open tabs.

## Answers

1. **Two toolset entries.** One browser toolset entry is the maximum for a request. All per-member settings belong in a single `configs` object, keyed by member name, where each value accepts `enabled` and `defer_loading` and omitted members keep their defaults. That entry is also where `cache_control` and `allowed_callers` go, under the client toolset rules shared with the computer use toolset.
2. **The helper's name.** No other entry may be called `browser`, so the helper needs a different name.
3. **Partial deferral.** `defer_loading` controls whether the toolset's definition is deferred for tool search, and it defaults to `false`. Every enabled member must resolve to the same value, yet here `navigate` is `true` and the rest are `false`. Either drop the setting or apply it throughout, which means 27 members when the four optional ones stay disabled, and `read_console` as well once it is enabled.
4. **Text in a tab result.** A successful `new_tab`, `list_tabs`, `switch_tab` or `close_tab` call returns one `browser_state` block alone, with no text or image. The handler should also expect a `tab_id` on `close_tab` and no input on `new_tab` or `list_tabs`.